**Customer-managed encryption keys for Anthropic Workspaces: how the clouds compare**

A customer-managed encryption key (CMEK) configuration is tied to an Anthropic Workspace through `external_key_id`, one of the attributes that the `anthropic_beta_workspace` data source of the Anthropic Terraform provider exposes. When the field is set, data stored for the Workspace is encrypted with the referenced key. Setting it requires CMEK to be enabled for the organization, and key configurations are created with the External Keys API. A second attribute, `compartment_id`, identifies the Workspace's encryption compartment. Its use varies by cloud.

| Key location | What to do with `compartment_id` |
|---|---|
| AWS KMS key that isn't bound to a user profile | Reference it in the KMS key-policy condition so the key is scoped to the compartment. |
| GCP | No reference is needed, because Anthropic enforces the compartment binding automatically. |
| Azure | No reference is needed, for the same reason. |

Key validation splits along a different line. For organizations that are not on Claude Platform on AWS, the required key configuration includes a separate value used during key validation, and Anthropic's CMEK integration guide describes that configuration. Claude Platform on AWS has no separate validation value. There, the organization's own key is validated against the Workspace's own `compartment_id` at attachment, so a key policy that uses the compartment condition needs the value added before the key is attached.

Claude Platform on AWS differs in two further ways. The `external_key_id` for an AWS KMS key is the key's ARN, and the organization's own key must be a single-Region key in the Workspace's Region. If that key is outside the Workspace's AWS account, it can be attached only by updating an active Workspace.